"The place was removed" can be puzzling in an error from the Claude Tag API, a beta for Claude Enterprise organizations only, where "place" stands for a channel or workspace. The full text is "the place was removed while this request ran; read it again and retry". From a Slack channel setup request, it shares a code with "the channel changed while this request ran" and "the settings changed while this request ran; read them again and retry". That code, sent with status `409`, is `slack_channel_set_up_settings_conflict`.